**Do centrally managed plugins carry over from the CLI to Claude Desktop?**

I run tooling for our engineering group, and we manage Claude Code plugins centrally. Some developers are moving from the terminal to the Code tab in Claude Desktop. Will they keep our plugins?

**Answer:** For local sessions, yes, with one exception. Plugins (reusable packages of skills, agents, hooks, MCP servers, and LSP configurations) that your organization manages centrally are available in Desktop local sessions the same way they are in the Claude Code CLI.

The exception is `disableSideloadFlags`, a setting an organization can apply: the desktop app withholds some plugins under it, and those won't be available. Developers who use WSL sessions should also know that plugins aren't available in them.